In the memo template of `/semester-handoff`, a skill in Anthropic's legal-clinic plugin for law school clinics, the Pending deadlines table is filled from the clinic's `deadlines.yaml` file. It has four columns, and tight deadlines get an urgency note:

```markdown
| Due | Type | Description | Notes |
|---|---|---|---|
| [date] | [type] | [one-line] | [if tight: "URGENT — due within [N] days of semester start"] |
```

The template says the incoming student's first job is to confirm that these deadlines are accurate and owned.